**Q: I run the egress proxy for a team deploying Claude Code self-hosted runners. What streaming and timeout settings do they need from me so sessions receive their messages?**

One request carries a session's messages from Anthropic, and it needs special handling:

```text
GET https://api.anthropic.com/v1/code/sessions/<session-id>/worker/events/stream
```

- **No buffering.** Pass the response through as it arrives. Its content type is `text/event-stream`.
- **Long lifetime.** Let the response stay open, which can be for up to an hour.
- **Idle timeout.** If the proxy has one, keep it well above 15 seconds, because Anthropic sends a keep-alive at least that often by default.

If the proxy buffers this response or ends it before passing anything on, a runner picks up the session but Claude never answers the first message. Self-hosted environments are a public beta feature on Team and Enterprise plans.